**My understanding is that I can tell whether a memory has changed without pulling down its whole text through the Anthropic Terraform provider. Correct?**

That's correct. The `anthropic_beta_memory` data source has two read-only attributes that are always set, whichever `view` the response uses. `content_size_bytes` is a Number giving the size of the memory's `content` in UTF-8 bytes, and `content_sha256` is a SHA-256 digest of those same bytes.

With `view=basic`, the `content` attribute is `null`, but both of these values still arrive. You can compare them with values you recorded earlier to detect changes to the memory, a text document in a memory store, without fetching its content.